A developer who signed in with `ant auth login`, or whose workload uses Workload Identity Federation for short-lived Claude API tokens, may find that neither credential is being used. The Claude SDK and the `ant` CLI skip the search for both when the environment variable `ANTHROPIC_API_KEY` is set, and they use that key. A credential handed to the SDK in code comes earlier still, ahead of `ANTHROPIC_API_KEY`.